**Scope of the browser toolset URL policy**

The URL policy (`url_policy` in Python, `urlPolicy` in TypeScript) is a function that approves or refuses addresses in Anthropic's beta browser toolset. Its reach is narrow: it examines only the URL carried by each `navigate` call, and it isn't a network control. The SDK invokes it for no other toolset call. It also skips the policy when the `navigate` input is `"back"`, `"forward"`, or `"reload"`, so those three values reach your driver without a policy check.